**Tracking who is subscribed in a Zoom Video SDK application on Windows**

Managing the lifecycle of video subscriptions requires a record of which users are currently subscribed and through which canvas. For the Zoom Video SDK for Windows, the Zoom plugin's `video-sdk/windows` skill recommends keeping that record in a map from user pointers to canvas pointers. Two guards protect it. A null user or one already recorded causes an immediate return, and a user is stored only after a successful subscribe call, whose result is held in `ret`:

```cpp
if (!user || subscribedUsers_.find(user) != subscribedUsers_.end())
    return;
```

```cpp
if (ret == ZoomVideoSDKErrors_Success) {
    subscribedUsers_[user] = canvas;
}
```

Both guards live in the helper `SubscribeToUser`, and the map is declared as `std::map<IZoomVideoSDKUser*, IZoomVideoSDKCanvas*> subscribedUsers_`.